**Q: Plain backend job that reacts to Zoom meeting events. Which approach?**

Webhooks, meaning events that Zoom sends to your server over HTTP. The guide "Retrieve Meeting Details and Subscribe to Events", part of the partner-built Zoom plugin for Claude, names standard backend processing as their best use. It rates webhooks as medium latency and low setup complexity, with account-level scope, so the events cover every meeting in the account.

For backend event processing, the guide chains two of the plugin's skills, `zoom-rest-api` → `webhooks`, in this order: first get the meeting, then filter the incoming webhook events. The filtering step is needed because the subscription is not limited to the meeting you fetched.